`live (custom)` is the status that the Claude for Manufacturing `custom-connector` skill records once a system is connected. It goes on that system's `### Systems` line in the plant profile, the file describing the plant's setup, and it is written through the `onboarding` skill's reconfigure. With the line recorded, every skill in the plugin that reads "CMMS connector live" or "CAD connector live" takes its live path. CMMS here refers to a maintenance management system.